The interleaved thinking beta lets two models reason between tool calls in the Messages API, and only with the deprecated extended thinking. It covers both Claude Opus 4.5 and Claude Haiku 4.5 on the Claude API, Amazon Bedrock (bedrock-runtime), Claude Platform on AWS and Claude Models on Google Cloud (Anthropic managed). Amazon Bedrock is narrower, with Claude Haiku 4.5 as its only beta model. Managed Agents lists neither model. The beta header is `interleaved-thinking-2025-05-14`.